Claude Opus 5.6 (`claude-opus-5-6`) carries a project-level condition on Claude Models on Google Cloud (Google managed). The Google Cloud project must meet one of two requirements: data sharing is turned on, or zero data retention has been approved for that model. A request to Claude Opus 5.6 from a project that meets neither one returns a 403 error.